Workspace planning on Claude Platform happens ahead of creation and weighs three needs: billing, access control and usage tracking. Workspaces are the divisions that organize an organization's API usage, so their structure should reflect those needs. Naming is the companion practice. Each workspace gets a clear name that indicates its purpose, for example "Dev - Internal Tools" or "Production - Customer Chatbot".